**Task-to-Skill matching with `pptx`**

Task-to-Skill matching is something Claude does on its own in a Messages API request that lists Agent Skills. Take a call to `claude-opus-5-6` with the code execution tool enabled and these Python SDK arguments:

```python
container={
    "skills": [{"type": "anthropic", "skill_id": "pptx", "version": "latest"}]
},
messages=[
    {
        "role": "user",
        "content": "Create a presentation about renewable energy with 5 slides",
    }
],
```

The message asks for a presentation, so Claude determines that the PowerPoint Skill is relevant. The prompt text never names the Skill.